How does a company get self-hosted Claude Managed Agents in the first place? Access has to be requested, and the people who receive that request are the company's Anthropic account team. Someone whose Claude Console organization already has access is in a different position: that person signs in to the Claude Console and selects that organization.